**Briefing: What to Know Before Evaluating Text-to-SQL With Promptfoo**

**Subject.** "Text-to-SQL with Claude" is a cookbook in Anthropic's claude-cookbooks GitHub repository, located at `capabilities/text_to_sql`. Its aim is to show how complex SQL queries can be generated from natural language, and it relies on three approaches: prompting techniques, self-improvement and RAG, which stands for retrieval-augmented generation.

**Contents.** The main tutorial is the notebook `guide.ipynb`. Data files for examples and testing sit in `data/`. The `evaluation/` folder holds evaluation scripts that use Promptfoo, an evaluation tool, and the instructions for them are in `evaluation/README.md`.

**Software required.** Both node.js and npm must be installed before Promptfoo can be used. There are two ways to get promptfoo itself: install it with npm, or run it directly through npx. The cookbook's evaluation guide uses npx. The README asks readers to be sure to follow its instructions, specifically the prerequisites about required packages.

**Capacity warning.** According to the README, a run of the full evaluation suite may require higher than normal rate limits. Its suggestion is to consider running only a subset of tests in promptfoo.

**Reviewing results.** When an evaluation has been run, its results can be viewed with this command:

```
npx promptfoo@latest view
```